# One meeting, four events: a timeline of the Zoom plugin's webhook handlers

The partner-built Zoom plugin in anthropics/knowledge-work-plugins includes a webhook example, in its use case "Meeting Details with Event Subscription", that tracks a meeting from start to finish. Each Zoom event carries its data in `payload.object`, and each handler changes a stored record of the meeting, called its state.

**The meeting starts.** On `meeting.started`, the state is created with the `topic`, `host_id` and `start_time` from `payload.object`. The `participants` array begins empty and the status is `in_progress`. The example leaves a REST API lookup of full meeting details as an optional addition here.

**Someone joins.** On `meeting.participant_joined`, the handler reads `payload.object.participant` and appends an entry holding `user_id`, `user_name`, `email` and `join_time`, with the status `in_meeting`.

**Someone leaves.** On `meeting.participant_left`, the handler looks up the entry whose `user_id` matches, writes `leave_time` into it, and changes its status to `left`.

**The meeting ends.** On `meeting.ended`, the meeting's status becomes `ended`, and `end_time` and `duration`, measured in minutes, are saved from `payload.object`. Post-meeting processing is then triggered.

**The records are finalized.** The function `processMeetingRecords` assembles an attendance report: meeting ID, topic, duration in minutes, total participants, and a name, email, join time and leave time for each person. Anyone without a recorded leave time is given the meeting's end time. The function finishes by deleting the meeting's in-memory state.

The join, leave and end handlers share one condition. Each does its work only when state for that meeting already exists, so events for a meeting with no stored state change nothing.